**How does an MCP client actually fetch one of the server's prompts?**

Under the Model Context Protocol (MCP) specification version 2026-07-28, the client sends a request with the method `prompts/get`. The schema calls this message `GetPromptRequest`, and its job is to get a prompt that the server provides.

It is an ordinary JSON-RPC request, which means it expects a response and has an identifier. Four fields make it up: `jsonrpc` set to `"2.0"`, an `id`, `method` set to `"prompts/get"`, and `params`. The `params` object is required and has the type `GetPromptRequestParams`, which is where you state the prompt's name.

```ts
interface GetPromptRequest {
  jsonrpc: "2.0";
  id: RequestId;
  method: "prompts/get";
  params: GetPromptRequestParams;
}
```